**One credential helper script for several environments**

Before 2026-09-15, Claude Desktop ran the `inferenceCredentialHelper` script in third-party (3P) deployments without any arguments, and that remained the behavior when none were configured. Version 2.110.0 made it possible for a single installed script to cover more than one environment by receiving arguments, delivered in the order they are listed. The list of arguments goes in `inferenceCredentialHelperArgs`.